**Which Claude Code analytics tab answers which question**

To see which skills and MCP servers lead in use, which MCP servers are known, how many users have skills, or how tools, features and agent types are used, open the Usage tab, which updates daily. For output measures such as pull requests and lines of code with Claude Code, PRs per user, adoption, suggestion accept rate, accepted lines, or a leaderboard whose users can be exported, open Productivity. A third tab is called Value. Together they form the Analytics > Claude Code page on Team and Enterprise plans.